Clay is treated as a peer of Apollo in the lead-finder skill of Anthropic's Small Business plugin: whichever of the two is connected runs the search, using the same approach with a different tool. Two Clay tools are named. `find-and-enrich-company` finds the look-alike companies, and `find-and-enrich-contacts-at-company` finds the people at them. Both are metered, and the skill therefore tells Claude to name the estimated credits before it searches.